Writing a runbook for a hotel concierge bot sold on several platforms, an engineer needs one entry per platform for making a workspace use the team's encryption key. All entries share two notes: grant Anthropic access to the key first, and an attached key can't be detached or replaced.

In the Anthropic Terraform provider, the rest depends on the platform in the provider block:

* **Claude API:** apply `anthropic_external_key` by itself and validate the key. Afterward, set `external_key_id` on the `anthropic_workspace`.
* **Claude Platform on AWS:** declare `anthropic_external_key` and set `external_key_id` on an `anthropic_workspace`. The act of attaching checks the key.
* **Claude Models on Google Cloud (Anthropic managed):** apply `anthropic_external_key` with Terraform, then switch to the Claude Console to verify the key and attach it.

Where the key is stored doesn't change which entry applies.